Ten models separate one vendor's two hosting options for keep-tail compaction, the Claude Messages API beta that follows a summary with verbatim recent turns. The Azure-hosted option has seven: Claude Haiku 5.5, Sonnet 5, Sonnet 5.5, Sonnet 5.6, Opus 4.8, Opus 5 and Opus 5.5. The Anthropic-hosted option has 17, matching Google Cloud (Google managed), so a model like Claude Opus 5.6 or Fable 5.1 is listed there but not on Azure. Both options belong to Microsoft Foundry.